Two cost sheets disagree at a school district's IT office. One describes the script in which Claude fills grades into a legacy desktop application, and the other describes its planned replacement. An analyst is tempted to copy the old overhead numbers into the new sheet.

The old numbers belong to the earlier versions of the computer use tool, `computer_20251124` and `computer_20250124`. Those versions add 466–499 tokens to the system prompt, plus about 735 input tokens for each tool definition, a figure measured with `computer_20250124`. They do not apply to `computer_toolset_20260801`. For that toolset with default members, the overhead is about 4,500 input tokens per request, covering member definitions and the tool use system prompt. The analyst should check which version identifier each integration declares and use the matching figures.